Building a Claude Code skill from nothing involves two tasks: writing the skill's file with frontmatter that is valid, and then checking that the skill actually loads. Both are taught in "Introduction to agent skills" on Claude Academy. The file that holds the skill, which is reusable guidance applied by Claude Code to matching requests, is named SKILL.md.